**Q: I need a thorough investigation of a topic that pulls from both the public web and our internal data. Should I use our "Ask Your Org" project or Claude's Research feature?**

Research is the better fit for that job. Claude's Research feature is designed for deep, multi-step research on specific topics, and it automatically performs extensive searches of the web and of internal data. Complex research projects are what it's best for.

Expect two trade-offs compared with enterprise search, the "Ask Your Org" project on Team and Enterprise plans: Research takes longer, and it may use more messages. Enterprise search is optimized for quick knowledge retrieval from the internal sources you've connected, so save it for finding specific information.